# Briefing: Style and Terminology Rules in brand-review

The brand-review skill (`/brand-review`) in Anthropic's Marketing plugin sets out the mechanical rules that a brand's style guide should cover.

**Choices to document.** For grammar and mechanics, the skill presents options and asks that the chosen one be documented and enforced consistently. There are nine such decisions:

1. Oxford comma: yes or no.
2. Headings: sentence case or title case.
3. Contractions: use or avoid.
4. Em dashes: with spaces or without.
5. Numbers: spell out 1-9 and use numerals for 10+, or always use numerals.
6. Percentages: "%" or "percent".
7. Date format, for example Month DD, YYYY or DD/MM/YYYY.
8. Time: 12-hour or 24-hour.
9. List fragments: periods or no periods.

**Formatting conventions.** These cover heading hierarchy (when to use H1, H2 and H3), image alt text requirements, code formatting for technical brands, and the use of callout or highlight boxes. Bold is for emphasis and italic is for titles or terms. Link text is always descriptive, never "click here".

**Preferred terms.** The skill recommends keeping a list that pairs each preferred term with its incorrect alternative. Its own list has six entries:

| Use this | Not this | Note |
|---|---|---|
| sign up (verb) | signup (verb) | "signup" is the noun form |
| log in (verb) | login (verb) | "login" is the noun/adjective form |
| set up (verb) | setup (verb) | "setup" is the noun/adjective form |
| email | e-mail | No hyphen |
| website | web site | One word |
| data is (singular) | data are | Unless the publication requires plural |